**Decision guide: when does the bolta-checks skill apply?**

The bolta-checks skill is included in "Bolta for Social Media checks," a plugin listed in the Claude plugin marketplace on claude.com. Two questions help in working out whether the skill is meant to come into play at a given point.

*Is Claude about to call a Bolta tool?* The skill's stated use begins with that condition. It concerns the point at which a tool call in Bolta is imminent.

*Does the tool do one of the things the skill names?* The named actions include:

- posting
- replying
- reacting
- approving
- scheduling
- turning a post down
- deleting

These are examples from the skill's description and should not be read as the complete set. The broader rule behind them is stated by category: Claude is to ask the user before any Bolta action that is public, approved, turned down or final.

When both answers are yes, the skill's direction is for Claude to put the question to the user before making the call. The plugin's listing describes what that looks like from the user's side: Claude shows what will happen, then waits for the user to say yes. The listing's own short name for this arrangement is "Bolta's checks in words."